**Q: How do I match a `ui` event to its tool call in commerce-agents, and does it work the same on the Agent SDK?**

Use `stream_id`. In anthropics/commerce-agents, `outcome_events` in `commerce_common/turn.py` stamps each `ui` event (one enriched component) with its call id as `stream_id`. It follows that event with the `tool_result`, whose `status` is one of `ok`, `error`, or `blocked`.

Delivery differs on the Agent SDK. Those runtimes run the same executor, but they return the payloads together in `result.ui` after the turn, so a host built on them reads the components from that field once the turn has finished.